**New hire starts Monday and needs dashboard access to our Claude Platform on AWS organization. I can't find an invite flow, so who grants it?**

Whoever administers your AWS IAM. On Claude Platform on AWS, organization membership is managed in AWS IAM rather than in the Claude Console, and signing in to the Claude Console is federated through IAM as well.

Your new hire must be able to assume an IAM role that carries this permission:

```
aws-external-anthropic:AssumeConsole
```

With that role assumed, they go to the **Claude Platform on AWS** service page in the AWS Console and sign in from there. Their Claude Console user is provisioned just-in-time on that first sign-in.